Halfway through a database migration, Tomás closed his terminal for the night. The next morning he was about to retype a summary of everything done so far, including which steps were left.

Claude Code 0.2.93 (April 30, 2025) addressed this with two flags for resuming conversations from where they left off:

```bash
claude --continue
claude --resume
```

The same release gave Claude access to a Todo list that helped it stay on track and be more organized, a good fit for a migration with many steps.

One limitation arrived two days later. Version 0.2.100 (May 2, 2025) made db storage optional, but missing db support disabled both `--continue` and `--resume`. Had Tomás been running that version without db support, neither flag would have been available.